Classmethod picked Claude Code after evaluating multiple AI agentic coding solutions. The Japanese cloud integrator's stated reason was that "the quality of the generated code was significantly superior to that of other products." Anthropic's customer story says that during an initial pilot, Claude Code showed exceptional accuracy and faithfulness to instructions and produced practical code optimized for Classmethod's specific technology stack.